**Does Claude for M365 transcribe my speech locally?**

*I figured that since dictation needs the desktop app, the speech-to-text must be running on my PC. Correct?*

That's not how it works. Nothing is transcribed on your device. Once you start dictating in Claude for M365, the add-in streams your audio to Anthropic's transcription service, which is the same infrastructure behind dictation in the Claude apps. The resulting text then displays in the composer in real time. The desktop requirement has a different cause: browser-hosted add-ins cannot access the microphone. Dictation runs in desktop Excel, PowerPoint, Word, and Outlook, and only for organizations that use direct Claude authentication.